Seeing a connector marked as connected in claude.ai tells you that OAuth sign-in succeeded for an MCP server reached through an MCP tunnel in Claude Enterprise. You may also want to know that the tools on that server work through the tunnel. That question has its own check, which follows the sign-in verification as an additional step: testing the tunnel with a tool call.